**Who is asking, for which customer, and for what**

Starting an approval means telling `auth.claude.com` several things at once:

- Your app: `client_id`, `client_assertion` (a JWT), and `client_assertion_type: "urn:ietf:params:oauth:client-assertion-type:jwt-bearer"`.
- The customer: `user_profile_id`.
- The request: `response_type: "code"`, `scope: "billing:attribution"`, `connection_type: "organization_shared"`, `connection_auth_target: "platform"`.
- The return trip: your registered `redirect_uri` and `state`.
- PKCE: `code_challenge` with `code_challenge_method: "S256"`.

Together these fields form the JSON body of the pushed authorization request that your back end sends in Linked billing, a Claude Platform OAuth beta.